**The Nimble plugin: one toolkit, two skills**

Nimble is a plugin in the Claude marketplace, where it is listed as a web data toolkit. According to that listing, it gives Claude the ability to fetch, search, scrape and crawl the live web, and to work with structured data agents. An agent, in Nimble's usage, is an extractor that pulls structured data from websites.

The plugin divides its work between two complementary skills. The first, Web Expert, serves immediate data retrieval, the kind of request that needs an answer now. The second, Agent Builder, is a reusable skill for creating structured extraction workflows that run at scale.

Behind both skills sits Nimble's cloud infrastructure, which the toolkit reaches by two routes: MCP and the Nimble CLI, its command-line interface. The toolkit also arrives with pre-built agents covering 50+ popular websites, so structured data extraction from those sites is available out of the box, before a user has built anything.

The two skills are linked. Once an agent has been built with Agent Builder, it automatically becomes available to Web Expert. Nimble's listing describes this as a feedback loop between ad-hoc extraction and repeatable pipelines: the skill that handles immediate requests can draw on the reusable agents produced by the skill meant for recurring work.